**Which `anthropic-beta` value do the Claude Files API and Skills API need? I remember both being beta features.**

Neither needs one. The Files API and the Skills API are out of beta, so requests to them go without an `anthropic-beta` header. They still need the basics: an `anthropic-version` header, for example `2026-10-21`, and an API key sent as `x-api-key` or `Authorization: Bearer <key>`.

Keep this separate from Claude Managed Agents, which does still require a beta header. An application that uses both sends `managed-agents-2026-04-01` on Managed Agents calls such as sessions and agents, sends `agent-memory-2026-07-22` on memory store calls, and needs no beta value for files or skills.